A cost analyst, Mei, downloads every Claude spending row for her Claude Enterprise organization and then trims it in a spreadsheet to see only fast-mode, long-context work in the US region.

The legacy `GET /v1/organizations/analytics/user_cost_report` endpoint (scope `read:analytics`) can filter on the server with array parameters of up to 100 items each:

- `user_ids[]`: tagged user IDs
- `models[]` and `products[]`: both include everything by default
- `speeds[]`: `fast` or `standard` inference mode
- `context_windows[]`: the pricing tiers `0-200k` or `200k-1M`
- `inference_geos[]`: `global`, `us`, or `not_available` for rows whose region is unset
- `slack_channel_ids[]`: usage from specific Slack channels

Mei's view takes three of these filters:

```
GET /v1/organizations/analytics/user_cost_report?starting_at=2026-03-01T00:00:00Z&speeds[]=fast&context_windows[]=200k-1M&inference_geos[]=us
```